The setup wizard of a brewery inventory app has a convenient button: it fetches one Activity Feed event and fills in the organization's identifier for the script that checks Anthropic's signed access record.

The button should go. In the Access Transparency transparency log (beta, served by the Compliance API), every checkpoint, meaning the signed statement of the log's state, names an origin. The origin is `axt.anthropic.com/` followed by the organization UUID, and that UUID is what makes a checkpoint yours. The feed's `organization_uuid` field does hold the same value, but the API being verified cannot be the supplier of it. Have an operator copy the UUID from the Claude Console at `platform.claude.com/settings/organization`, and build the string locally, as in this Python sketch with an illustrative UUID:

```python
ORG_UUID = "25f6429a-3293-49bf-afed-cb312911554b"  # copied from the Console
ORIGIN = f"axt.anthropic.com/{ORG_UUID}"
```

Never read the origin from an API response either.